**Q: My understanding is that Anthropic's AI-native SDLC playbook has AI write the code but keeps QA as a checkpoint between stages. Correct?**

The first half holds, but the QA part is mistaken. In the Build stage of the playbook's software development lifecycle (SDLC), AI generates both tests and code. Institutional knowledge is maintained as versioned, machine-readable `CLAUDE.md` files and skills, whereas traditional teams handwrite tests and code and write documentation after the main development. QA gates at stage boundaries belong to the traditional process. In the playbook's Test stage, they give way to continuous evals woven through implementation, so checking happens during the work and not only at the boundary between phases.